Working a BoldTrail database in plain language is the stated purpose of one plugin in the Claude marketplace. A user links Claude to their own BoldTrail account and then makes requests in ordinary words, for example asking for a contact's full profile and timeline. The plugin that makes this link is named BoldTrail, and its marketplace tagline reads "Take action with BoldTrail".